A send that failed or is still in progress cannot be credited with sourcing a deal when Claude attributes opportunities to Common Room rep actions. That excludes `failed` and `started` rows and leaves those carrying `status: "succeeded"`. The same contact may show up in multiple rows, and among the actions kept for a domain, the earliest qualifying one is reported as first touch. The rule applies in path A (action-first domain match) of roi-attribution, a skill in the partner-built Common Room plugin.